**When one chat hits Claude's "different conversation" 400, should I flip `"drop_block"` on for all users and keep retrying?**

No, keep the switch to that one conversation and retry once. On Claude API models with preserved thinking, such as `claude-sonnet-5-5`, send the `thinking-binding-controls-2026-08-01` beta header and `thinking.block_binding.prefix_mismatch_behavior: "error"` on every request, which makes an invalid thinking block a 400 on every model. When the error arrives:

1. Set that conversation alone to `"drop_block"` for all of its later requests.
2. Store the choice with the conversation, because the API doesn't remember it between requests.
3. Send the request again, one time.
4. Log the error.

Getting the same error back means the setting didn't reach the API.